Gym members keep asking a fitness app for workout variations, and its TypeScript developer has started writing AWS request signing by hand to get them from Claude on Amazon Bedrock. The package `@anthropic-ai/bedrock-sdk` offers a ready client for the `bedrock-runtime` endpoint:

```typescript
import AnthropicBedrock from "@anthropic-ai/bedrock-sdk";

const client = new AnthropicBedrock({
  awsAccessKey: "<access key>",
  awsSecretKey: "<secret key>",
  awsSessionToken: "<session_token>",
  awsRegion: "us-west-2"
});

const message = await client.messages.create({
  model: "global.anthropic.claude-opus-4-6-v1",
  max_tokens: 256,
  messages: [{ role: "user", content: "Suggest an easier push-up" }]
});
console.log(message);
```

Include `awsSessionToken` when the credentials are temporary. The keys can be dropped from the code entirely in favor of the default AWS credential providers, for example `~/.aws/credentials` or `AWS_ACCESS_KEY_ID` and `AWS_SECRET_ACCESS_KEY` in the environment. For Claude Opus 4.6, install with `npm install @anthropic-ai/bedrock-sdk@0` and pin it: the latest SDK defaults to API version `2026-10-21`, unsupported on Bedrock by models numbered 4.6 or lower.